**The memory tool's `str_replace` command**

`str_replace` is the command of Claude's memory tool (`memory_20250818`) that Claude Sonnet 4.6 used to update an existing memory file in the Claude Cookbook memory tutorial of May 22, 2025. The call named the file's path under `/memories`, and the result confirmed the edit. Claude applied it to `/memories/review.md` at the end of the first code review session and edited that same file again during the second session, a separate conversation.

```
Memory tool: str_replace /memories/review.md
Result: File /memories/review.md has been edited successfully
```